Asking every candidate for a role the same questions is what makes an interview "structured". Tying each question to particular skills and behaviors makes it "competency-based", and relying on behavioral and situational questions makes it "evidence-based". These three definitions belong to the design principles of interview-prep, a skill in the human-resources plugin of Anthropic's anthropics/knowledge-work-plugins repository.